**Deciding which comments a person should look at, using Claude**

Automated filtering and human review can both be driven by a single assessed value: the risk level of a comment. To obtain it, an application gives Claude the message, its unsafe categories and specific instructions for judging risk. The requested reply is a JSON object with the fields `risk_level`, `categories` and an optional `explanation`. The surrounding system then filters the comment or flags it for a reviewer according to the level. Anthropic demonstrates this flexible approach for the Claude API in the Python function `assess_risk_level`.